When is it safe to execute a tool call or store a JSON result from Claude Opus 5.6? With strict tool use or structured outputs, a response can stop for a reason such as `schema_enforcement_failed`, which marks output that doesn't match the schema and should be discarded. The application therefore looks at why the response ended before it touches the content. Tool calls go ahead only if the stop reason is `tool_use`, and JSON is accepted only if it is `end_turn`.